**Telling where a group came from and which roles it holds**

Some groups are made by hand in claude.ai, while others are synced from an external identity provider using SCIM, the System for Cross-domain Identity Management. The Claude Compliance API labels the first kind `direct` and the second `scim` in the `source_type` field. To learn which roles a group has been assigned, match the IDs in its `roles` array against List Compliance Roles. An excerpt of a synced group's record:

```json
{
  "id": "rbac_group_01P9qRsTuVwXyZa2BcDeFgHjK",
  "source_type": "scim",
  "roles": ["rbac_role_01N2pQrS8tUvWxYz5AbCdEfGh"]
}
```